Before sending her data-warehouse instructions for Claude to the rest of the analytics team, Priya worries that she left out a required field or pointed to a file in the wrong place. She wonders whether she has to check everything by hand.

The `package_skill.py` script described in the skill-creator guide, part of the plugin-dev plugin in `anthropics/claude-plugins-official`, validates a skill automatically before it packages anything. A skill is a folder with a required SKILL.md file and optional resources. The validation checks four things:

- YAML frontmatter format and required fields (the frontmatter is the metadata block in SKILL.md that holds `name` and `description`)
- skill naming conventions and directory structure
- description completeness and quality
- file organization and resource references

Priya triggers these checks by running `scripts/package_skill.py <path/to/skill-folder>`; packaging follows only if they pass.